**`Read(.env)` and `Read(**/.env)` deny rules in Claude Code**

`Read(.env)` and `Read(**/.env)` are equivalent deny rules in Claude Code, because a bare filename follows gitignore semantics and matches at any depth. Either one blocks any `.env` at or under a directory the rule anchors at, such as the current directory. On Claude Code v2.1.325 or later, each additional directory is an anchor too. A `.env` anywhere else, such as in another project or above every anchor directory, isn't blocked. `Read(//**/.env)` blocks any `.env` on the filesystem.

```json
{
  "permissions": {
    "deny": [
      "Read(.env)"
    ]
  }
}
```